Several weeks after setting up her pocket computer, a nursing student wants the newest project files and searches for an update button that she cannot find. She set up her Cardputer-Adv with the `/maker-setup` command of the cwc-makers plugin, from the anthropics/claude-plugins-official repository, and the same command is how she gets a fresh copy. According to the command's instructions, re-running `/maker-setup` later just re-downloads the moremas/build-with-claude repo, which is about 500KB, so no update mechanism is needed. She types it again:

```
/maker-setup
```

The files go into the `build-with-claude/` directory under the current working directory. If `git` is available and that directory already exists, the command has Claude use `git pull`. If `git` is not available, it has Claude download the GitHub archive instead of installing `git`.